Support agents at a bicycle retailer spend their day copying ticket text out of the help desk and pasting it into Claude. Their systems administrator, Tobias, would like Claude to reach the help desk directly for every agent, with no setup left to individuals.

In Claude Desktop on third-party (3P), the way to give users a connector is a managed MCP server, meaning a server that the administrator provides in the organization's managed configuration, where such servers are listed under `managedMcpServers`. Tobias has three things to do: add the managed MCP server, set up its sign-in, and allow MCP Apps.

Leaving the job to the agents isn't a direct option for a remote server, because users of Claude Desktop on 3P can't add remote MCP servers from the app's settings. Managed MCP servers also take precedence over anything that users add.